Which IAM roles need changes when customer-owned storage on Amazon S3 gets a new KMS key? For Enterprise Frontier Safeguards (beta on Claude Platform), with roles made through your own tooling, the answer is all but one. Grant them use of the new key, and remember that two roles, `transcripts` and `review`, have write conditions naming the key, which need the new one as well. The single exception is the `media-erasure` role.